**How to Find and Read the Files from a `/claim-chart` Run**

These steps apply to the `/claim-chart` skill in the litigation-legal plugin of Anthropic's anthropics/claude-for-legal repository, which produces patent and civil element charts.

1. **Start with the summary readout.** A run ends by listing the claim(s), target(s), jurisdiction, phase, element counts by state, the gap list, and file paths, with a reminder that every cell is a lead.

2. **Open the right folder.** With an active matter, files are saved here, and a one-line entry is appended to `history.md`:

   ```
   ~/.claude/plugins/config/claude-for-legal/litigation-legal/matters/<matter-slug>/claim-charts/
   ```

   Otherwise they go to the practice-level `claim-charts/` folder.

3. **Pick a format.** The chart is written as markdown, as CSV (the values plus a `_sources` companion file), and as Excel or Sheets according to your preference.

4. **Check the header.** Each output carries the work-product header. The skill loads it, along with your role, decision posture and document storage, from `~/.claude/plugins/config/claude-for-legal/litigation-legal/CLAUDE.md`.

5. **Read the notice at the top.** Claude is told never to drop or soften it. It says the chart is a draft for attorney analysis and verification, not a filed contention, an MSJ (motion for summary judgment) brief, an opening statement, or a legal opinion. Each mapping is a lead to verify against the underlying material, and gap detection is a starting point for discovery or a motion rather than a conclusion about the merits.

6. **Expect leading apostrophes in some cells.** The skill calls for apostrophe-prefix neutralization before writing any cell value that begins with `=`, `+`, `-`, `@`, a tab, or a carriage return.